**How do I isolate long-context token usage by region in the Claude analytics API?**

Combine two filters on the beta endpoint `GET /v1/organizations/analytics/usage`. `context_windows[]` selects a context-window pricing tier, either `0-200k` or `200k-1M`. `inference_geos[]` selects an inference region: `global`, `us` or `not_available`. That last value matches rows where the region is unset.

```
GET /v1/organizations/analytics/usage?starting_at=2026-03-01T00:00:00Z&context_windows[]=200k-1M&inference_geos[]=us
```

To see all tiers and regions next to each other, drop the filters and send `group_by[]=context_window` and `group_by[]=inference_geo`, which gives a row for each pairing that had usage. Array filters like these accept at most 100 items each.